Float rounding never touches the spend cap of a Claude Managed Agents session, because the cap travels as a string of whole cents. Converting a dollar figure means multiplying by 100: $25.00 becomes `"2500"`, $5 becomes `"500"`, and fifty cents is `"50"`. Zero, leading zeros and decimal strings like `"25.00"` are not valid. The field in the session budget that holds this string is `max_list_cost.amount`.